**Choosing an integration when the work is on the user's machine**

If a task calls for Claude to read or change things on the user's own computer, for example editing code in the filesystem or running Git operations, a remote connector is the wrong fit, because there are local resources it cannot reach. The task needs a Model Context Protocol (MCP) server running locally. In Claude Desktop, the installable package that supplies one is a desktop extension.